A processor payout can be missing from Xero's bank lines entirely when the feed was never set up or the bank is handled manually. Payouts that are present and reconciled are compared net-to-net with the processor's settlement report so that fees can be verified, and a settlement CSV route is retained for feedless processors or for owners who ask to have fees checked. For the missing-line case, Anthropic's month-end-prep skill (Small Business plugin) turns to the CSV match in its paypal-settlements.md file.